**Q: I ran Claude Code from an empty folder with a fresh config directory and project settings off, and the problem is still there. Should I keep digging through my `~/.claude` files?**

No. A problem that persists in a clean-configuration session, meaning one started with a fresh `CLAUDE_CONFIG_DIR` and `--setting-sources user`, has its cause outside your user and project configuration. Run `/status` inside the session to check for managed settings, which still apply there; that command lists the active settings sources. Next, check your shell for environment variables, since some settings can be set that way and they act as another override layer. After those two checks, continue with general Claude Code troubleshooting.